**Ctrl+C in Claude Code**

`Ctrl+C` cancels the current operation in Claude Code, and it is the first solution that Anthropic's `claude-code-monitoring-guide` troubleshooting guide offers under "Commands Hanging or Freezing". That entry deals with Claude Code becoming unresponsive during operations. If Claude Code remains unresponsive after the key combination is pressed, the guide's next step is to close the terminal and restart.